**Worked example: swapping one plugin for another in a single update (Python SDK)**

A support team is replacing an old triage plugin with a newer one. Both are attached through a Claude Tag Bundle, which loads plugins into Claude's sessions in the Slack channels and workspaces it's attached to. The example uses the Claude Tag API, currently in beta and restricted to Claude Enterprise organizations.

The Enterprise Admin API key in `ANTHROPIC_API_KEY` needs `read:claude_tag` for the read and `write:claude_tag` for the change. Looking up the ID of the organization's new plugin required a third scope, `read:plugins`.

A Bundle's plugins aren't edited entry by entry. Every update supplies a full list, and that list takes the place of the previous one. A swap is therefore one fresh read, two edits in memory, and one write:

```python
import anthropic

client = anthropic.Anthropic()

BUNDLE = "capp_011CZkZjLP1cWxj5EtMmdgbq"
OLD = "plugin_01Hq3vX8kZcN2mB7pR4tY9wL"
NEW = "plugin_01Mr2wP7sU3aJ8vX5cY6nS9t"

current = client.beta.organization.claude_tag.bundles.plugins.retrieve(BUNDLE)

plugin_ids = [p for p in current.plugin_ids if p != OLD]  # leave out = remove
if NEW not in plugin_ids:
    plugin_ids.append(NEW)                                # include = add

result = client.beta.organization.claude_tag.bundles.plugins.update(
    BUNDLE,
    plugin_ids=plugin_ids,
)

for plugin_id in result.plugin_ids:
    print(plugin_id)
```

All other entries are copied across on purpose. Sending only `[NEW]` would strip the Bundle of every other plugin, since the update drops whatever `plugin_ids` lacks. The loop at the end prints the new list from the response.

The team warns its channels before running the script. A plugin update can end a session that's running in a channel that uses the Bundle, with a new session started to replace it. They also check beforehand that they won't need `OLD` again, because the API can't add some removed plugins back.